**Why Job Titles Are Hard to Classify: The Case of Aura Intelligence**

A job title means little without the industry it comes from. At a bank, a Vice President typically holds a mid-level position, while in a tech company the same title signals senior leadership. Anthropic's case study of Aura Intelligence uses this example to explain the problem that Aura faced.

Aura Intelligence is a small software company in North America. It builds an AI-driven platform for what it calls Organizational Decision Intelligence (ODI), turning billions of workforce data points into insights that management consulting firms, private equity firms and hedge funds use for business decisions. Its clients come to it to analyze hiring trends, skills evolution, workforce dynamics and competitor benchmarks.

Making sense of job titles and roles across different industries and languages was a fundamental challenge for Aura's initial system. Without AI capabilities, it categorized roles through basic manual lookups and fuzzy matching. That manual approach could not capture industry context such as the difference between the two kinds of Vice President.

Aura moved the task to Claude in Amazon Bedrock. With that setup, the company processes and analyzes over 200 million titles and industry pairings across multiple languages. The case study reports that title classification, which had taken 2-3 months, became a 30-minute automated process. It also reports 94% overall classification accuracy for Aura's system, rising to 100% in the tech, finance and medical sectors.